A home-brewing and fermentation app answers questions with `claude-fable-5-2` through the Python SDK. Its developer enabled the beta `fallbacks` parameter, which makes the Claude API re-run a declined request on another model inside the same call. One reply still came back refused, so she began writing a retry that sends the question to `claude-opus-4-8`.

That retry repeats what the API already did. With server-side fallbacks on, `stop_reason: "refusal"` on the final response means the whole chain refused, fallback model included. The app should treat the turn as declined and read `stop_details`.

```python
response = client.beta.messages.create(
    model="claude-fable-5-2",
    max_tokens=16000,
    betas=["server-side-fallback-2026-07-01"],
    fallbacks=[{"model": "claude-opus-4-8"}],
    messages=[{"role": "user", "content": "..."}],
)
if response.stop_reason == "refusal" and response.stop_details:
    print(response.stop_details.category, response.stop_details.explanation)
```

The parameter is rejected by the Batches API, unavailable on Amazon Bedrock, Vertex AI and Microsoft Foundry, and not listed for Claude Platform on AWS.